The `resource` object of an RBAC Role Permission in the Claude API carries different identifier fields according to its `type`. Type `"organization"` comes with `organization_id`, the UUID of the organization. Type `"connector"` comes with `connector_id`, the ID of the connector. Type `"all_connectors"` has only the `type` field and no identifier. An organization resource looks like this:

```json
{
  "organization_id": "3c4f5e6d-7a8b-49c0-9d1e-2f3a4b5c6d7e",
  "type": "organization"
}
```

These shapes are returned by the beta List RBAC Role Permissions endpoint, which is for Claude Enterprise organizations only.